A landscaping software company wants to run a garden-design agent with sandboxes on its own servers. The lead developer looks for a way to turn this on and finds none. A contractor mentions that a client organization he belongs to already uses it.

The feature they want is self-hosted Claude Managed Agents, and access is by request. The company asks for it by contacting its Anthropic account team.

The contractor's case is different. A person who belongs to a Claude Console organization that already has access signs in to the Claude Console at https://platform.claude.com and switches to that organization. If he had a documentation page for the feature open, he reloads it after switching.

The lead developer's next step is therefore a message to the account team, unless a colleague confirms that one of the company's own Console organizations already has access.